# Code review: collecting results from a Claude Managed Agents coordinator run

The script under review uses the Python SDK with Claude Managed Agents (beta). It opens a session for a coordinator, the agent that delegates to subagents, and gathers the output once the run has finished. `coordinator`, `env` and `resources` were built earlier, and the code that sends the request and waits is omitted.

```python
BETAS = ["managed-agents-2026-04-01"]

session = client.beta.sessions.create(
    agent={"type": "agent", "id": coordinator.id, "version": coordinator.version},
    environment_id=env.id,
    resources=resources,
    title="Proposal: Meridian Health",
    betas=BETAS,
)

for ev in client.beta.sessions.events.list(session.id, limit=1000, betas=BETAS):
    if ev.type == "agent.thread_message_received":
        print("".join(b.text for b in ev.content if b.type == "text"))
    elif ev.type == "agent.tool_use":
        proposal = ev.input["content"]
```

**Session creation: approved.** The call supplies the coordinator's ID and version, the environment ID, the mounted resources, a title and the beta value.

**Printing reports: two changes.** Joining text blocks is the right way to read the raw `send_to_parent` payloads, which are what subagents return to the coordinator. Add `ev.from_agent_name` as a label. Every subagent ran in a context of its own with only its own tools, so the reports will look different from one another. Guidance from an advisor, the stronger model that a coordinator can consult, arrives through this event type too, and its content can be withheld. Append `or "[redacted]"` so that empty text is handled.

**Recovering the file: needs a filter.** The branch accepts any tool call. Match the `write` tool and the file path before reading the content:

```python
proposal = ""
for ev in client.beta.sessions.events.list(session.id, limit=1000, betas=BETAS):
    if (
        ev.type == "agent.tool_use"
        and ev.name == "write"
        and ev.input["file_path"].endswith("proposal.md")
    ):
        proposal = ev.input["content"]
        break
```